**ticket-deflector with several matching PayPal transactions**

When more than one PayPal transaction matches a customer, the ticket-deflector skill in Anthropic's small-business plugin tells Claude to surface all of them and pause. Its example lists the amount, date and status of each:

> *"Found 2 PayPal transactions for this customer: (1) USD 49.00 · 2026-03-14 · Completed · (2) USD 129.00 · 2026-04-01 · Completed. Which one is this about?"*

Claude waits for the owner to confirm before writing the draft. Auto-picking the most recent transaction and proceeding without telling the owner is marked as the bad approach.